**From stalled invitations to a staff note: the policy path in Anthropic's nonprofit admin webinar**

Anthropic describes a common delay among nonprofits adopting Claude: many teams wait to invite staff until somebody records how Claude handles their data and what staff are allowed to use it for. The webinar "Claude for Nonprofits: An Admin's Guide to Data Handling and AI Policy" deals with both questions. On the question of permitted use, its material can be laid out as a path with five parts.

1. **Staff input.** The approach to the policy starts from an easier way to get input from staff.
2. **The template.** The AI use policy template is one page long. It sorts uses into three groups: what is encouraged, what is off-limits, and what needs asking first.
3. **Drafting and signature.** The webinar shows how to get the policy drafted and signed in a week.
4. **Rollout.** The session goes through the few steps needed for rollout.
5. **The invitation.** Admins are given a short note to send to staff when they invite them.

For a staff member, the three groups in the template correspond to three possible answers about a given use of Claude. The use is encouraged, it is off-limits, or the person has to ask before going ahead.